**Two ways to reject a prompt in Claude Code**

Rejecting a submitted prompt and telling the user why can be done in two ways. A hook can exit with code 2 and write the explanation to stderr, or it can return JSON such as `{"decision": "block", "reason": "Explanation for decision"}`. Stderr text in the first case is handled just like `reason` in the second. The explanation goes to the user, not into Claude's context, except for blocked Code Mode output on versions before v2.1.328. Both methods belong to the `UserPromptSubmit` hook, which allows the prompt when `decision` is omitted.